Tasklet's customer agents were executing 450,000 agent actions per day five months after launch, according to Anthropic's case study on the company. An agent action here means a tool call, and the total was spread across thousands of customer agents. At that point Tasklet users were also creating roughly 2,000 new agents each day on the Claude-based automation product.